On Monday morning, an IT help desk lead named Sofia gets a ticket from an employee who cannot sign in to Claude for Government. A second ticket says a new hire landed in the wrong team. Sofia is a tenant administrator, one of the people who manage the agency's whole deployment, and she wants to know where to look.

Both tickets lead to the Identity and access page of the tenant admin portal. There, tenant administrators can find out why someone cannot sign in, and they write the routing rules that place users into organizations, which is what Sofia should review for the misplaced hire. The same page is where they connect single sign-on and manage the token for SCIM provisioning. Only tenant administrators can open the portal, so an organization's owner role alone does not reach this page.